Per-release tags are the first thing Claude Code needs in order to find an earlier compatible release of a plugin, meaning one that supports a user's Claude Code version when the newest release's `engines` range doesn't. The requirement applies to marketplace entries with a `github`, `url`, `git-subdir`, or relative-path source. For each release, set `version` in `plugin.json`, then create a tag and push it in the repository hosting the plugin. A past release is tagged by checking out its commit first. Users need Claude Code v2.1.323 or later.

```bash
claude plugin tag --push
```